**Q: I was planning a script that creates API keys and deletes old ones through `client.organization.apiKeys`. Does the Anthropic TypeScript SDK have those calls?**

No create or delete method is listed for API keys. `client.organization.apiKeys` offers three methods: retrieve, update and list.

```
client.organization.apiKeys.retrieve(apiKeyID) -> APIKey
// GET /v1/organizations/api_keys/{api_key_id}
client.organization.apiKeys.update(apiKeyID, { ...params }) -> APIKey
// POST /v1/organizations/api_keys/{api_key_id}
client.organization.apiKeys.list({ ...params }) -> APIKeysPage
// GET /v1/organizations/api_keys
```

With these, your script can list the organization's keys as an `APIKeysPage`, fetch one by ID, or update one. `retrieve` takes only the key's ID, while `update` adds a parameters object and sends a POST to that same path. Both return an `APIKey`.